An open-source maintainer has two Claude Code sessions both called `api-worker`, each in a different checkout of her project. She needs to know which is which before asking Claude to pass along a warning about a breaking change.

The `/list-agents` command in Claude Code, which shows the sessions Claude can reach for cross-session messaging, prints each local session's working directory. Two sessions sharing a name but running in different directories can be told apart by their paths. One exception applies: while the session she runs the command from is connected to Remote Control, the connection that links sessions across machines, the working directories are left out of the output. Cross-session messaging needs Claude Code v2.1.224 or later on macOS and Linux, including WSL 2, or v2.1.234 or later on native Windows.